**Before editing any prompts, what should I decide when starting a hill-climb on my Claude app's eval?**

Decide what the climb should optimize. A hill-climb is the loop of running a fixed eval, reading the failures, changing the app and running again, and the `/claude-api hillclimb` workflow asks about the goal before anything else. The candidates come from the metrics and perf fields that your eval actually records. A higher score is one possible purpose. The others are lower cost per request, lower latency, and a move to another model with the headline metric recovered there. The loop behaves differently for each of these, which is why the goal is settled ahead of the question of which part of the app to edit.